A developer who needs Claude's output to parse cleanly and conform to a chosen JSON schema gets that from the Claude API feature called structured outputs. The validity promise covers responses that finish normally. There is no extra tool to declare for it, because the feature works as an enhancement of the Messages API itself, acting on the response format, on tool parameter validation, or on both.